**Decision guide: which Microsoft Foundry hosting supports on-demand compaction for your Claude model**

You want your application to pick the moment when Claude summarizes a long conversation. That is on-demand compaction: a Messages API request with the `compaction` parameter returns a summary block in place of a reply. It is in beta on Microsoft Foundry, and the supported models depend on whether Foundry is hosted on Azure or hosted on Anthropic.

**Either hosting works** if your model is one of these seven, which make up the whole list for Foundry hosted on Azure:

- Claude Opus 5.5, Claude Opus 5, Claude Opus 4.8
- Claude Sonnet 5.6, Claude Sonnet 5.5, Claude Sonnet 5
- Claude Haiku 5.5

**Only Foundry hosted on Anthropic lists your model** if it is one of these ten:

- Claude Fable 5.2, Claude Fable 5.1, Claude Fable 5
- Claude Mythos 5.2, Claude Mythos 5.1, Claude Mythos 5
- Claude Opus 5.6, Claude Opus 4.7, Claude Opus 4.6
- Claude Sonnet 4.6

The two groups together are the 17 models that Foundry hosted on Anthropic supports.

**Neither hosting lists your model** if it is Claude Mythos Preview. The Claude API does support on-demand compaction on that model.

Version numbers are a poor guide here. On Azure hosting, Claude Sonnet 5.6 is listed while Claude Opus 5.6 is not, and Claude Opus 4.8 is listed while Claude Opus 4.7 is not. Check the exact model name.

Whichever hosting you choose, the feature requires the beta header `compact-2026-09-04`. It belongs on the summarization request and on every later request that carries the signed `compaction` block.